`state`, `nonce` and the code verifier are created anew for every click when you use a pushed authorization request in Sign in with Claude (beta). Save them in the user's session together with the returned `request_uri`. Steps 2 to 4 (checking the callback, exchanging the code, validating the ID token) rely on the three saved values. In Python, `secrets` generates them and authlib derives the challenge:

```python
import secrets
from authlib.oauth2.rfc7636 import create_s256_code_challenge

state = secrets.token_urlsafe(32)
nonce = secrets.token_urlsafe(32)
code_verifier = secrets.token_urlsafe(64)
code_challenge = create_s256_code_challenge(code_verifier)
```